In the manifest of a plant-disease photo captioner, a developer renamed one dependency line to match a new import and kept the old version number, producing `httpx2>=0.27`. A teammate suggests deleting the line altogether, since the package gets installed anyway.

Neither choice is right for the `anthropic` Python SDK 1.x. The SDK does bring in `httpx2`, its HTTP layer, transitively, but a project whose own modules import `httpx2` directly should declare it. The specifier has to follow the `httpx2` version line, which starts at 2.0, so a value copied from an old `httpx` pin such as `>=0.27` is never correct.

```
anthropic>=1,<2
httpx2>=2.0
```

Matching the version that `anthropic` resolved is also fine; this command helps with that:

```
pip index versions httpx2
```